Diego, a penetration tester, ends most engagements with the same chores in the Conviso Platform. He records new findings, opens tickets for developers, updates the state of older issues and starts another round of testing. He wonders which of these routine changes an assistant could reach directly.

The Conviso MCP Server, a plugin in the Claude marketplace, has curated write shortcuts for the most common writes. Through an MCP client, an application that calls the server's tools, the shortcuts can change an issue's status; create vulnerabilities, projects, assets and tickets; run DAST (dynamic application security testing); and trigger an AI-pentest.

Diego's chores match that list: creating vulnerabilities, creating tickets, changing issue status, and running DAST or triggering an AI-pentest. The server's other form of write tool is a generic allowlisted mutation engine with list, describe and execute operations.